**Does streaming change where the project and user profile IDs go on an EFS request in Bedrock? I want one cheat sheet for every API.**

Streaming changes nothing: each API's streaming version takes the IDs the same way as its non-streaming one. What varies is the API. An Enterprise Frontier Safeguards (EFS) request on Amazon Bedrock names the end customer's project and the user profile linked to it, placed as follows:

- **Messages:** the project ID goes in the `anthropic-workspace-id` header, and `user_profile_id` goes in the body.
- **`InvokeModel`:** the project ID goes in the `X-Amzn-Bedrock-ProjectIdentifier` header, and `user_profile_id` goes in the body.
- **`Converse`:** the project ID is `projectIdentifier` in the body, and `user_profile_id` belongs in `additionalModelRequestFields`.

Of the three, only `Converse` carries the project ID in the body instead of a header.